`context-1m-2025-08-07` is the beta header that enabled the 1M token context window for Claude Sonnet 4.5 and Claude Sonnet 4. That beta had a retirement date of April 30, 2026. After the date, the header has no effect on these two models, and any request that exceeds the standard 200k-token context window returns an error. Developers who still need a 1M context window should migrate to Claude Sonnet 4.6 or Claude Opus 4.6.